The product manager of a small online language school is estimating work for a chat bot on the school's website. She wonders whether she must also budget for phone-specific code and server-side work. The virtual-agent skill of the Zoom plugin, a partner-built Claude plugin in anthropics/knowledge-work-plugins, marks exactly these two layers of the Zoom Virtual Agent architecture as optional.

The first optional layer is a native bridge for Android/iOS. The second is backend automation that uses OAuth plus REST knowledge base (KB) APIs. The layers that the skill lists without the "optional" label are the web or mobile host app, the Zoom Campaign SDK (`zcc-sdk.js`), campaign or entry routing, and bot conversation state. She can plan around those four, and treat the native bridge and the backend automation as separate items that she includes only if the project needs them.